**Where keep-tail compaction runs**

Beta access to keep-tail compaction (`compact-2026-09-04`), which summarizes a Claude conversation's older turns and resends recent ones verbatim, covers these platforms:

- Claude API
- Amazon Bedrock
- Amazon Bedrock (bedrock-runtime)
- Claude Platform on AWS
- Claude Models on Google Cloud (Google managed)
- Microsoft Foundry

One entry works differently. On `bedrock-runtime`, the feature is available through the InvokeModel API, and the beta goes in the request body. The models that support it are not identical on every platform.